A spreadsheet of old tickets, each already categorized by a human agent, sits unused at a sneaker resale shop. Its developer wants a script that marks Claude's answer right or wrong for every row.

The classifier needs one more argument for this. In Anthropic's Python evaluation example, which calls Claude Haiku 5.5 on the Claude API, the signature becomes `classify_support_request(ticket_contents, actual_intent)`, where `actual_intent` is the known category from the test case. After extracting `summary` and `intent` from the response, the function ends this way:

```python
correct = actual_intent.strip() == intent.strip()
return summary, intent, correct, usage
```

`correct` is true when both labels are identical once surrounding whitespace is removed. `usage` comes from `message.usage` and carries the call's token counts for working out cost. When Claude declines a ticket, the function returns `"", "", False, usage`, so that row scores as wrong.